**The example `debugger` subagent for Claude Code**

`debugger` is Anthropic's example Claude Code subagent that both analyzes issues and fixes them. It is described as a specialist for errors, test failures, and unexpected behavior:

```yaml
---
name: debugger
description: Debugging specialist for errors, test failures, and unexpected behavior. Use proactively when encountering any issues.
tools: Read, Edit, Bash, Grep, Glob
---
```

Edit is in the tool list because fixing bugs requires modifying code. That sets it apart from the example `code-reviewer` subagent, which does not include Edit.